**Script walkthrough: from an uploaded file ID to printed agent replies (Managed Agents, PHP)**

An upload alone does not put a file in front of the agent. `$client->files->upload(...)` is the first of two steps and yields a file ID. The second step names that ID, along with a mount path, in the `resources` argument when a Claude Managed Agents session is created. This walkthrough starts with `$file`, `$agent` and `$environment` already in hand and needs PHP SDK 1.0.0 or later.

```php
use Anthropic\Beta\Sessions\BetaManagedAgentsFileResourceParams;

$session = $client->beta->sessions->create(
    agent: $agent->id,
    environmentID: $environment->id,
    asyncTools: ['type' => 'enabled'],
    resources: [
        BetaManagedAgentsFileResourceParams::with(fileID: $file->id, mountPath: '/data.csv'),
    ],
);
```

The named arguments match Anthropic's PHP example: agent ID, environment ID, `asyncTools` enabled, and the resource list. The single resource places the upload at `/data.csv`.

Next, open the stream before sending the request, because it delivers only later events. It needs a streaming Guzzle client, as the default buffered client never returns here.

```php
$stream = $client->beta->sessions->events->streamStream(
    $session->id,
    requestOptions: ['transporter' => new GuzzleHttp\Client(['stream' => true])],
);
$client->beta->sessions->events->send(
    $session->id,
    events: [[
        'type' => 'user.message',
        'content' => [['type' => 'text', 'text' => 'List the columns in /data.csv']],
    ]],
);

foreach ($stream as $event) {
    match ($event->type) {
        'agent.message' => array_walk(
            $event->content,
            static fn($block) => $block->type === 'text' ? print($block->text) : null,
        ),
        default => null,
    };
    if ($event->type === 'session.status_idle' && $event->stopReason->type !== 'requires_action') {
        break;
    }
}
$stream->close();
```

Replies arrive as `agent.message` events whose `content` is a list of blocks. `array_walk` visits each block and prints the text ones, while the `default` arm ignores everything else. If the agent's tools can pause for approval, the loop must also answer each `ask` at its own event, or the session keeps waiting.